The flattening guide (`references/flattening_guide.md`) belongs to the instrument-data-to-allotrope skill, which ships in the Bio-Research plugin in Anthropic's knowledge-work-plugins GitHub repository. Titled "Flattening ASM to 2D CSV", it explains how to convert ASM, a hierarchical JSON format that nests instrument measurements inside documents, into flat two-dimensional tables. The guide names three destinations for those tables: import into a LIMS such as Benchling, STARLIMS or LabWare, analysis in a spreadsheet, and data engineering pipelines.